**Installed `@anthropic-ai/bedrock-sdk`. What do I import to make a client?**

Import `AnthropicBedrock`, which is the client class of the Anthropic SDK for AWS Bedrock, the TypeScript and JavaScript library for accessing the Claude API via AWS Bedrock. It is a named export, so it goes in braces:

```js
import { AnthropicBedrock } from '@anthropic-ai/bedrock-sdk';

const client = new AnthropicBedrock();
```

Calling the constructor without arguments assumes that your AWS credentials are already set up in a way the AWS Node SDK will recognise, typically a shared `~/.aws/credentials` file or the `AWS_ACCESS_KEY_ID` and `AWS_SECRET_ACCESS_KEY` environment variables. From there, `client.messages.create(...)` sends a message.